A systems administrator named Yuki paid for Claude Pro from the desktop app on her Linux workstation. She wants to stop the renewal and has started drafting an email to ask someone to do it for her.

She can do it herself in a few clicks. For a Pro, Max, or Ultra plan bought on the web version of Claude (claude.ai) or on Claude Desktop for Mac, Windows, or Linux, the steps are:

1. Log in on a web browser or open the desktop app.
2. Click your initials or name in the lower left corner.
3. Select "Settings" from the menu.
4. Go to Settings > Billing (claude.ai/settings/billing).
5. Click the "Cancel" button.

Yuki should finish at least 24 hours before her next billing date to avoid another charge. Pro stays available until the current billing period ends.